**Q: The rebalance review offered me a wealth projection. That's basically a forecast of where the client's money will be, isn't it?**

A: It isn't presented as one. In the portfolio-rebalance-review skill of Anthropic's Claude for Financial Advisors plugin, the wealth projection is one of three optional further reads on the portfolio built in the analytics step (Step 2b). It comes from the connected analytics platform's projection read and takes the form of percentile bands simulated from forward assumptions. The skill requires it to be labeled as a hypothetical range, and never as a forecast or a plan result. Claude runs it only if the advisor accepts the offer, and frames it as the platform's own finding.